**`limit`, `page` and `next_page` working together**

`limit` controls the page size of the Admin API's `GET /v1/organizations/academy/enrollments`. It accepts 1 to 1,000 and defaults to 20 Claude Academy enrollments. `page` moves forward through the results and takes the `next_page` value from the previous response. Each follow-up request has to repeat the filters and order of the request before it. A `next_page` of `null` marks the last page.

```
GET /v1/organizations/academy/enrollments?limit=1000
```